**Annotated terminal session: creating a CMEK key for Claude Platform on AWS**

An engineer needs an AWS KMS key for customer-managed encryption keys (CMEK). She works in the AWS account that hosts the organization and has saved this policy as `key-policy.json`, with the placeholders filled in:

```json
{
  "Version": "2012-10-17",
  "Statement": [
    {
      "Sid": "AccountRootAdmin",
      "Effect": "Allow",
      "Principal": {
        "AWS": "arn:aws:iam::<AWS_ACCOUNT_ID>:root"
      },
      "Action": "kms:*",
      "Resource": "*"
    },
    {
      "Sid": "AllowClaudePlatformOnAWSCrypto",
      "Effect": "Allow",
      "Principal": {
        "Service": "aws-external-anthropic.amazonaws.com"
      },
      "Action": ["kms:Encrypt", "kms:Decrypt", "kms:GenerateDataKey"],
      "Resource": "*",
      "Condition": {
        "StringEquals": {
          "kms:EncryptionContext:anthropic:compartment_uuid": ["<COMPARTMENT_UUID>"]
        },
        "ArnLike": {
          "aws:SourceArn": "arn:aws:aws-external-anthropic:*:<AWS_ACCOUNT_ID>:workspace/*"
        }
      }
    },
    {
      "Sid": "AllowClaudePlatformOnAWSDescribe",
      "Effect": "Allow",
      "Principal": {
        "Service": "aws-external-anthropic.amazonaws.com"
      },
      "Action": "kms:DescribeKey",
      "Resource": "*",
      "Condition": {
        "ArnLike": {
          "aws:SourceArn": "arn:aws:aws-external-anthropic:*:<AWS_ACCOUNT_ID>:workspace/*"
        }
      }
    }
  ]
}
```

She then runs one AWS CLI command:

```bash
aws kms create-key \
  --region <REGION> \
  --description "Anthropic CMEK" \
  --key-usage ENCRYPT_DECRYPT \
  --policy file://key-policy.json
```

*Note on `--region`.* She substitutes the region of the workspace, because the key and the workspace must share a region.

*Note on `--policy`.* The flag reads the saved file, so the key is created with her policy.

*Note on the output.* She copies `KeyMetadata.Arn`. That ARN is what gets registered in Claude. An alias ARN would be refused, and so would a multi-Region key.

The session covers the first half of a four-part sequence: create the key with its policy, copy the ARN, add the ARN as an encryption key in the Claude Console, and attach the key to a workspace. She can do the remaining two parts in the Console after signing in through AWS, or script them with the endpoints that the IAM actions documentation lists. The final part is one-way, because an attached key can't be removed or replaced.